**"Provide helpful error messages" and "Handle edge cases"**

"Provide helpful error messages" is the fifth best practice for Claude Code plugin commands in the plugin-dev plugin's command-development reference (`plugin-features-reference.md`, anthropics/claude-plugins-official). It asks messages to explain what went wrong, suggest how to fix it and offer alternatives. The sixth practice, "Handle edge cases", lists four examples: missing files, invalid arguments, failed script execution and missing dependencies.